**Q: I've picked a value for the `thinking` field on my Claude API requests. Is the value the whole story for configuration?**

A: No, two more pieces belong to it. Claude's thinking configuration includes display defaults, so find out what the default is before you build anything that depends on how thinking is displayed. Using thinking also brings its own limits, and those limits apply to the request. If you're adding thinking to a request you already send, compare that request against those limits first. Anthropic's thinking configuration reference documents the display defaults and the limits in the same place as the `thinking` field itself, along with what each Claude model does with each value of the field.